**Q: I'm new to the Compliance API. I read an old local session and it opens with one empty message, then picks up mid-conversation. Is the beginning missing because of a bug?**

Check that first message's `provenance`. If `type` is `content_unavailable` and `reason` is `retention_elapsed`, nothing is broken. On GET `/v1/compliance/apps/sessions/local/{local_session_id}/messages`, `retention_elapsed` means the content lies past your organization's retention boundary, the cutoff set by its retention period. Turns at or before the child organization's boundary are never returned. A session that straddles the boundary carries one leading placeholder instead, and that single placeholder stands in for every pre-boundary turn. You will not get one placeholder per missing turn.